Configuring a Managed Agents server of your own, keeping it running, and writing code that connects to it are all tasks you can bring to Claude. In self-hosted Claude Managed Agents, where you host both the service and the sandboxes, the preparation is to have Claude read the operator guide for your version first. That guide comes in the archive of each release under the name `operator-guide.md`.